An operations lead at a retailer is planning an AI program and cannot decide whether it should serve programmers or everyone else. She asks how a large company split the work.

TELUS did both, along two dimensions described in Anthropic's customer story. On one side, developers use Claude for software development through tools such as GitHub Copilot, Cline and Claude Code. On the other, team members in every department create custom AI solutions for their own needs through Fuel iX, TELUS's proprietary generative AI platform. The story's examples of those team-built solutions cover accessing HR policies, real-time translation, brand guidelines and conversation coaches. For her plan, the TELUS pattern is coding tools for the developers and a shared platform where any department builds what it needs.